**Changed `AWS_PROFILE` in my terminal but my Claude Managed Agents script on Amazon Bedrock ignores it. Earlier I ran an export-credentials command there. Related?**

Yes. The command in question, used with AWS CLI version 2 when the SDK client can't get a role's credentials, is this one:

```bash
eval "$(aws configure export-credentials --profile my-profile --format env)"
```

It loads that profile's credentials into the shell, and in that shell they take priority over `AWS_PROFILE`. To load a different profile this way, run the command with that profile's name in place of `my-profile`.

These credentials also expire. When that happens, rerun the command and restart your program. Claude Managed Agents is available on Amazon Bedrock in beta.